**Which Claude Opus versions are still fully supported?**

*I'd heard every Opus 4 variant was on its way out. We run `claude-opus-4-6`. How much runway is there compared with newer Opus models?*

Claude Opus 4.6, 4.7 and 4.8 are all Active, Anthropic's label for fully supported, recommended models. On Anthropic-operated platforms, including the Claude API, the active Opus models have these tentative earliest retirement dates:

| API model name | Not sooner than |
| --- | --- |
| `claude-opus-5-6` | December 21, 2027 |
| `claude-opus-5-5` | September 22, 2027 |
| `claude-opus-5` | July 24, 2027 |
| `claude-opus-4-8` | May 28, 2027 |
| `claude-opus-4-7` | April 16, 2027 |
| `claude-opus-4-6` | February 5, 2027 |

Your model has the nearest date of the six. Amazon Bedrock and Claude Models on Google Cloud (Google managed) can differ, since partners run them.